**How much about my skills and plugins gets sent with each message in Claude for M365?**

Every chat request carries the name and description of each skill that is turned on, whether or not Claude ends up using it. When Claude does use a skill, the add-in also sends that skill's instructions and Markdown files. If you sign in with a Claude account, each request additionally lists the name and description of every plugin you have turned on, along with the names of the plugin's skills and connectors. With a Claude account sign-in, your organization's Claude settings can turn skills off, and doing so stops both the skill and the plugin information from being included.